Your Anthropic account team is the contact for reporting a compromised MCP tunnel in Claude Enterprise. Tell them about the incident, and include any token revoke that did not succeed. The investigation also includes a log review, which covers two sets: the tunnel stack logs saved earlier in the response (for example `~/tunnel-logs.txt`) and the logs of your own MCP servers. In both, look for activity that you don't recognize.